With sandboxing switched on in Claude Code, some processes still run outside the sandbox: those started by a mod. The sandbox covers the Bash commands Claude runs. A mod is a plugin that handles events from inside Claude Code with your permissions, and no sandbox applies to it, so enabling sandboxing doesn't confine the programs that an installed mod launches.